**New to Claude Code here. I put an environment variable in my repo's `.claude/settings.json` under `env` and it seems to do nothing. How can I tell what happened?**

It may be one that project files aren't allowed to set. Claude Code bars project settings (`.claude/settings.json`) and local settings (`.claude/settings.local.json`) from setting variables that a checked-out repository shouldn't control, such as `CLAUDE_CONFIG_DIR` or `CLAUDE_CODE_OAUTH_TOKEN`. It drops each such variable and logs a warning, which you can see by launching in debug mode:

```bash
claude --debug
```

The only values in this group that still get through are a few that turn telemetry off. To fix the problem, move the variable to your shell, your user settings (`~/.claude/settings.json`), or your organization's managed settings.